**An update that leaves no agent to call**

An update in Claude Managed Agents (beta) is judged by the settings it results in. If `subagents` or `workflows` ends up with unsaved, inline agents switched off and an empty `predefined_agents` list, the server returns a 400 error. A valid restriction names at least one agent, as in this part of a `multiagent_20261001` block (not offered on Amazon Bedrock):

```json
{
  "workflows": {
    "type": "enabled",
    "inline_agents": { "type": "disabled" },
    "predefined_agents": [
      { "type": "agent", "id": "agent_01Lm4cV8yQ2tNs7XbKdR5h", "version": 2 }
    ]
  }
}
```

The line that allows only listed agents is `"inline_agents": {"type": "disabled"}`.